Reducing the room that end users have to violate Anthropic's policies can be done through the design of a product built on the Claude API. One approach lets people interact with Claude only through a limited group of prompts. Another confines Claude to reviewing one particular body of knowledge, a corpus the developer already holds. Anthropic calls these designs customization frameworks and places them in its Intermediate tier of safeguards.